**Troubleshooting Claude Academy lessons and quizzes**

*Symptom: a quiz is closed, although retakes are supposed to be unlimited.*
Claude Academy sets no cap on quiz attempts, but it does have a daily limit on completion badges, which are earned by passing a course's quizzes. Once you reach that limit, quizzes in any course where you don't yet hold the badge stay closed. They open again at midnight US Pacific time. Previous failed attempts never count against you, because each try is graded fresh.

*Symptom: the page is in Spanish or Chinese, but the video is in English.*
This is expected. Dubbing exists in German, French, Japanese, and Korean for most videos in two courses, Claude 101 and AI Fluency: Framework and foundations. Almost everywhere else the video plays in English. Look for a transcript, which is usually translated when one exists.

*Symptom: the video is too fast or too slow, or there is no transcript.*
Open the gear menu in the video player and pick a playback speed. Transcripts appear under the player, but only some lesson videos have one.

*Symptom: a code sample fails, for example on a deprecated flag.*
Report it through the support messenger in the corner of the page. Include the course, the lesson, and the code sample, and the report goes to the content team. You can finish the course without waiting for the fix.